**Values change applied on Kubernetes. Which command shows the storage test result?**

For self-hosted Claude Managed Agents, each server tests its file store (the storage behind the Files API, currently in preview) when it starts. After you apply the values change, print the result from the server logs:

```bash
kubectl -n cma-server logs -l anthropic.com/role=server --tail=-1 | grep 'file store'
```

A good store prints `the file store works: the server wrote, read and deleted an object`. A bad one prints `the file store failed its check`, with the cause in the line's `error` field. Empty output is not a pass. When neither line shows up, read the logs and confirm that the server actually started.